**Q: Need a PHP script that prints the ID of every model available through the Claude API, the whole list and not only the first batch. What's the loop?**

In the Claude API PHP SDK, `$client->models->list()` returns a page object. Call `pagingEachItem()` on that page and loop over what it gives you. It fetches every item, so each `$model` in the loop is one model:

```php
foreach ($client->models->list()->pagingEachItem() as $model) {
    echo $model->id, "\n";
}
```

If the models on the page you already have are enough, call `getItems()` on it instead, which covers the current page only. Don't drop the method call and loop over the page itself: a bare `foreach` over a page yields pages rather than models.